**Showing what an old Claude Code conversation costs to resume**

Picking up a stale conversation re-sends its context, and a hook can surface that cost before any request goes out, for instance in a `systemMessage`. From Claude Code v2.1.251 on, a `SessionStart` hook gets the needed data under two conditions: the session's `source` is `"resume"` or `"fork"`, and Claude has responded at least once in the transcript. The data comes as `seconds_since_last_response`, `context_tokens`, `prompt_cache_likely_expired`, and `estimated_cache_write_usd`.